**Q: `listSubkeys` is marked optional, so I skipped it. Will the subagent functions still work against my store?**

One will and one won't. In the TypeScript Claude Agent SDK, a `SessionStore` adapter needs only `append` and `load`, but `listSubagents({ sessionStore })` depends on `listSubkeys` and requires your adapter to implement it. `getSubagentMessages({ sessionStore })` is more forgiving: it calls `listSubkeys` if the method exists, and when the method is undefined it falls back to the direct subpath.

To list a session's subagents from the store, add the method with this signature:

```typescript
listSubkeys?(key: {
  projectKey: string;
  sessionId: string;
}): Promise<string[]>;
```